**Do I need to delete old thinking blocks before I send the next user message to Claude Haiku 4.5?**

No, the Claude API handles that. Thinking blocks hold the reasoning Claude produces before it answers, and each model sets which returned blocks stay in the context. By default, Claude Haiku 4.5 keeps only the turn in progress. As soon as you send a user message that isn't a tool result, all the earlier thinking blocks are removed from the context. Claude Sonnet 4.5, Claude Opus 4.1, Claude Opus 4 and Claude Sonnet 4 share that default on platforms that still serve them. If you want different behavior, thinking block clearing changes the default in either direction.